**I'm building a live view of what Claude is about to run in its sandbox. With streaming on, how does the command reach me?**

With `"stream": true` on a Claude Messages API request that includes the code execution tool, a call opens with a `content_block_start` event. Its block has type `server_tool_use` and a name such as `bash_code_execution`. The input follows as partial JSON in `content_block_delta` events whose delta type is `input_json_delta`:

```sse
event: content_block_start
data: {"type": "content_block_start", "index": 1, "content_block": {"type": "server_tool_use", "id": "srvtoolu_xyz789", "name": "bash_code_execution"}}

event: content_block_delta
data: {"type": "content_block_delta", "index": 1, "delta": {"type": "input_json_delta", "partial_json": "{\"command\": \"python analyze.py\"}"}}
```

The opening event tells you which sub-tool is being called. The command text itself is in the `partial_json` field of the deltas, which carry the same `index` as the block they belong to.